`/scaffold-commerce-agent`, a commerce-builder plugin command in `anthropics/commerce-agents`, has a scaffolded service write its own routes. Session start passes the principal (the user or merchant identity) to `SessionStore.start`, which is the line that authentication replaces. Chat streams the turn's `AgentEvent`s through `to_sse`. Memory routes come from `install_memory_routes` in `demo_common/memory.py`. A merchant agent adds apply and discard routes, written as `change_action` does it. The reference files `storefront.py` and `merchant.py` are not copied, because most of each serves the demo web apps.